Connector tools showing Blocked, missing desktop extensions, and a disabled GitHub integration are expected when a Claude Enterprise organization leaves the chat-only HIPAA configuration. Connectors, desktop extensions, and network egress are affected only where no Owner accepted their terms, and the egress domain list survives. The built-in GitHub integration goes off regardless. In Organization settings, an Owner uses Connectors for GitHub and for each connector in turn (terms first, then tool permissions), Connectors > Desktop extension allowlist for extensions, and Capabilities > Code execution for egress. The cause is the move to the unified HIPAA configuration.